**We have a huge list of agent ideas. How do Anthropic's engineers cut a list like that down?**

Anthropic's forward deployed engineering (FDE) team says most enterprises it works with have anywhere from tens to hundreds of proposed agentic use cases, and its first job is helping narrow that backlog to the ones that are high value and ready to build. Every use case goes through two checkpoints. Checkpoint 1 asks whether it is agent-shaped, viewed through both a technical and a commercial lens. Checkpoint 2 asks whether it is ready to build. The two answers sort the use case into one of four buckets: Build, Delay, Redirect or Backlog. A use case that passes both checkpoints goes to Build and advances to the next phase, Discover and design.